**Q: Finance forwarded me a question about "Claude Consumption Units" and I have no idea what those are. Where do they come from?**

Claude Consumption Units are the billing unit for Claude in Microsoft Foundry. When your applications call Claude models through Foundry, that usage is billed in Claude Consumption Units, and you pay for it through the Azure Marketplace. Cost management happens in your Azure subscription, so that is where your finance team should look for this spending. The arrangement covers both deployment types in which Claude is offered in Foundry resources, Global Standard and US Data Zone Standard. For the pricing details themselves, check the Claude in Microsoft Foundry pricing page.